A paying Claude subscriber who cannot get into their account may want to cancel, find out whether a refund is possible, or track down their login information. Anthropic's support team can act on all three, on one condition: details of the account and of the payment method used have to be validated first. These tasks make up subscription support for users with access trouble.